# Worked example: reading a Get Federation Rule response

An administrator wants to understand a workload identity federation rule named `prod-deploy-pipeline`. Calling the Claude API's Get Federation Rule endpoint, `GET /v1/organizations/federation_rules/{federation_rule_id}`, with the rule's ID and an `org:admin` OAuth access token returns one `FederationRule` object. Below is an excerpt, in which several values are placeholders.

```json
{
  "id": "fdrl_01SDCCSbTxrXDpWc1phhtcfK",
  "name": "prod-deploy-pipeline",
  "match": {
    "audience": "audience",
    "claims": { "foo": "string" },
    "condition": "condition",
    "subject_prefix": "subject_prefix"
  },
  "target": {
    "service_account_id": "svac_01SDCCSbTxrXDpWc1phhtcfK",
    "type": "service_account",
    "service_account_name": "service_account_name"
  },
  "created_at": "2024-10-30T23:58:27.427722Z",
  "created_by_actor_id": "created_by_actor_id",
  "updated_at": "2024-10-30T23:58:27.427722Z",
  "updated_by_actor_id": "updated_by_actor_id"
}
```

**What is this object?** It is an authorization rule that ties an external OIDC identity to Anthropic. The rule checks its match conditions, resolves a target, and mints an OAuth access token for that target.

**What does it check?** The `match` object holds the conditions in `audience`, `claims`, `condition` and `subject_prefix`. Of these, `claims` is a map of string values.

**Who receives the token?** According to `target`, a service account does. Its `type` reads `"service_account"`, its `service_account_id` is `svac_01SDCCSbTxrXDpWc1phhtcfK`, and `service_account_name` gives its name.

**When was it created or changed, and by whom?** Creation is recorded in `created_at` and `created_by_actor_id`, and updates are recorded in `updated_at` and `updated_by_actor_id`. The full response also includes `archived_at` and `archived_by_actor_id`, which the excerpt omits.